**Which key does what at the Claude Code prompt**

To find out which commands and skills are on offer in a Claude Code session, a user types `/`. Finishing a partly typed command is done with Tab, and going back through command history is done with the ↑ key. Changing what Claude may do without asking, known as the permission mode, takes `Shift+Tab`, which cycles through the modes. Anthropic lists these four as time-saving shortcuts for beginners.